While testing whether his furniture-assembly helper could reason less, a developer also tightened the system prompt and tried a smaller model in the cheap arm. The cheap arm won on cost, but he cannot say which of his three edits earned the win or caused two new wrong answers.

An effort sweep on the Claude API compares effort levels, which scale thinking and tool-call depth. It is honest only when the compared requests are byte-identical except for `output_config.effort` and use the same model throughout. The whole difference between two cells should be this:

```
cell A: output_config.effort = "low"
cell B: output_config.effort = "high"
```

The model, prompt, tools and every other byte stay fixed. His prompt edit and model swap can each be tested later as a separate change against the eval.